The `mcp-client-2026-09-15` header covers two platforms only: the Claude API and Claude Models on Google Cloud (Anthropic managed). It is one of the beta headers for the MCP connector, the beta feature through which a Messages API request uses remote Model Context Protocol (MCP) servers. Claude Platform on AWS and Microsoft Foundry do not list this value. A request to either of those two should carry `mcp-client-2026-11-21` or `mcp-client-2025-11-20` in its place.